# Code review: client setup for Foundry in the Anthropic Python SDK

**Submitted change.** The goal is to call Claude on the team's Foundry resource.

```python
from anthropic import Anthropic

client = Anthropic(api_key="...")
```

**Comment 1: wrong class.** Foundry has its own client in the Anthropic Python SDK. Please replace `Anthropic` with `AnthropicFoundry` in both the import and the constructor, and name the Foundry resource.

**Comment 2: the key can leave the file.** The `api_key` argument of `AnthropicFoundry` defaults to the `ANTHROPIC_FOUNDRY_API_KEY` environment variable. With that variable set, the constructor needs no literal key:

```python
from anthropic import AnthropicFoundry

client = AnthropicFoundry(resource="my-resource")
```

**Comment 3: consider dropping the key entirely.** For enhanced security, `AnthropicFoundry` accepts Azure AD (Microsoft Entra) authentication as an alternative to an API key. The client receives a token provider through the `azure_ad_token_provider` argument, and `resource` is passed next to it. Two names from `azure.identity` build the provider: `DefaultAzureCredential` creates the credential, and `get_bearer_token_provider` combines that credential with `"https://ai.azure.com/.default"`.

```python
from anthropic import AnthropicFoundry
from azure.identity import DefaultAzureCredential
from azure.identity import get_bearer_token_provider

token_provider = get_bearer_token_provider(
    DefaultAzureCredential(),
    "https://ai.azure.com/.default"
)

client = AnthropicFoundry(
    azure_ad_token_provider=token_provider,
    resource="my-resource",
)
```

**Verdict: changes requested.** Comment 1 is blocking, because the submitted code does not use the Foundry client. Comments 2 and 3 describe the two ways to authenticate, so pick one of them. Setting `ANTHROPIC_FOUNDRY_API_KEY` keeps API-key authentication, and the token provider moves the client to Microsoft Entra.